**Tolerating long silences in a Claude API stream from Java**

Some applications need a stream to survive a gap of more than 5 minutes between pieces of data. That gap is the point at which the Anthropic Java SDK fails a stream that has already started. To allow a longer silence, or an unlimited one, give the streaming request a `timeout` made with `Timeout.builder()` and its `read` method:

```java
// Allow 15 minutes with no data
Timeout.builder().read(Duration.ofMinutes(15)).build()

// No limit
Timeout.builder().read(Duration.ZERO).build()
```